**A 503 from Create Plugin that should not be retried**

A Plugin upload to `POST /v1/organizations/plugins` can end half-finished: the Plugin and its first version are saved, yet claude.ai cannot use them. Sending the same create again fails with `plugin_name_taken`. The way to finish is to take `plugin_id` from the response's `details`, where `plugin_version_id` also appears, and create a version on that stored Plugin. This state is signaled by HTTP 503 with `registration_pending` in `error.details.error_code`. It concerns Claude Enterprise organizations, since the Plugins API excludes Claude Platform (Claude Console) organizations and any with HIPAA readiness enabled.